**Claude Tag API: base path and required header?**

The endpoints sit under this path:

```
/v1/organizations/claude_tag/
```

They are used with this header:

```
experimental-claude-tag-2026-10-21
```

Both belong to the Claude Tag API, which Anthropic announced on October 23, 2026 for reading and changing Claude Tag settings on Slack channels and workspaces. The endpoints are in beta and are offered to Claude Enterprise organizations. Note that the date embedded in the header, 2026-10-21, differs from the announcement date, so copy the header value exactly as written instead of building it from the release date.